A data engineer is cautious about add-ons. Before installing anything into Claude Code, she wants to know how it stores its records and at which moments it steps into a session. She is looking at the Baton plugin, which gives long-running work a memory across sessions.

Baton's storage model is simple: every task is a folder, and the folder holds a logbook. Four local hooks, which fire at set points in a session, keep the work in that shape:

- `SessionStart` runs when a session starts.
- `UserPromptSubmit` runs when a prompt is submitted.
- `Stop` runs when Claude finishes responding.
- `PostToolBatch` is the fourth hook included with the plugin.

These hooks load in Claude Code, whether in the terminal, an IDE or the desktop app's Code tab, but not in a claude.ai chat.